A scheduled task in Claude Cowork is created by asking Claude to set one up or by opening Scheduled in the sidebar. This example runs a custom `/offer-package` skill:

```
Set up a scheduled task for weekdays at 9am: check the hiring folder for candidates who moved to Offer overnight, run /offer-package for each, and write the email draft, filled offer, and HTML deck to Hiring/<role>/offers.
```

If the task uses a folder on your computer, keep the computer on and awake with the Claude desktop app open so Claude can access it.